**Why not copy the `drop_block` snippet into requests where I've turned Claude's thinking off? It looks harmless.**

The snippet changes more than error handling. On the Claude API, `prefix_mismatch_behavior: "drop_block"` (sent with the `thinking-binding-controls-2026-08-01` beta header) works only when `thinking.type` is `"adaptive"`. A request that uses `"disabled"` or `"between_tools"` has thinking off, so adopting the snippet would turn thinking on and add output tokens. For those requests, clear the "bound to a different conversation" 400 by editing the history: take out the block the error names and each `thinking` and `redacted_thinking` block after it, keep the rest, and resend. Remove all such blocks if the history has `role: "system"` messages or two same-role messages in a row.